**A `system` message that changes how hard Claude works**

To make one stretch of a cached conversation more thorough and another stretch cheaper, the new level can be delivered in `messages` rather than at the top of the request. The carrier is a `system` message in that array, and changing the level this way preserves the prompt cache, whereas editing the top-level `output_config.effort` can invalidate cached prefixes. Only some models accept it, Claude Sonnet 5.5 on supported platforms among them. The Claude Messages API calls this mechanism per-message effort.